**Giving the reasoning somewhere else to go**

An explanation in the reply gets in the way when code expects a lone letter. On `claude-opus-5-6`, which has thinking on by default and accepts no prefilled `assistant` message, the Messages API request can tell Claude to reason in its thinking and leave only the answer visible. The `user` question is the sole message, and the instruction reads:

```python
system="Answer with only the letter of the correct option. Work it out in your thinking first. The reply is plain text with no Markdown and holds nothing but the answer."
```

That top-level `system` field is the system prompt, and its result still needs checking.